# Questions from an agent developer moving from Claude Opus 5 to Claude Fable 5.2

**Why did the commentary between tool calls vanish from my interface?**
Claude Fable 5.2 delivers that narration as progress updates in `thinking` blocks, with at most one before any tool call. Claude Opus 5 used `text` blocks for it. Set `thinking.display` to `"updates"`, a beta value that returns the updates as text and hides the reasoning, or to `"summarized"`, which returns both. Show whichever `thinking` blocks between `tool_use` blocks have content.

**My Python code ran with thinking disabled and reads `content[0].text`. Is that still safe?**
No. Messages API responses from Claude Fable 5.2 place `thinking` blocks first, so pick blocks by their `type`. Reconsider `max_tokens` too, because thinking and response text both count against it.

**Can conversations begun on `claude-opus-5` continue on `claude-fable-5-2`?**
Yes, and their earlier reasoning survives, because Claude Fable 5.2 reads Claude Opus 5's thinking blocks.

**What happens if my router sends one back to Claude Opus 5?**
The request succeeds. Claude Opus 5 can't read Claude Fable 5.2's blocks, so the API discards them before the model sees them and doesn't charge for them. Turns from then on lack that reasoning.

**Must I write my own retry for requests that Claude Fable 5.2 declines?**
A custom retry is one option. The other is `fallbacks: "default"`, which re-runs a declined request on another model. That parameter needs the `server-side-fallback-2026-07-01` beta header and is in beta on the Claude API and Claude Models on Google Cloud (Anthropic managed).